Turning off default adaptive thinking on Claude Haiku 5.5 (`claude-haiku-5-5`) or Claude Opus 5 (`claude-opus-5`) requires an effort level of `high` or below. On Claude Sonnet 5 (`claude-sonnet-5`) the thinking type alone does it. A Messages API request for Claude Haiku 5.5 could include these fields:

```json
{
  "model": "claude-haiku-5-5",
  "thinking": {"type": "disabled"},
  "output_config": {"effort": "medium"}
}
```

The type doing the work is `disabled`. Do not reuse it for Claude Sonnet 5.5 (`claude-sonnet-5-5`), which rejects `disabled` with a 400 error.